Holding prices at the older model's level leaves most of an upgrade's saving in place in two of Anthropic's coding measurements. On the SWE-bench Pro subset at default effort, a 78% drop in cost per solved task became about 69%, and an 87% drop became 85%. The first pair is Claude Opus 5 to Claude Opus 5.5, and the second is Claude Sonnet 5 to Claude Sonnet 5.5. The type of work matters: the Opus saving is 40% on typical workloads, and the Sonnet saving is up to 30% for most work.